# Design Review: "Use an Agent for All Support Tickets"

**Proposal.** Replace our ticket workflow on Claude Platform with one agent, in which Claude picks each next step and the tools it uses.

**Comment 1: scope.** A feature on Claude can be a single request, a workflow of several requests in an order our code sets, or an agent. The bigger build often does better, yet it tends to cost more and keep customers waiting longer. An agent is meant only for open-ended tasks, where we can't predict how many steps are needed or write them down ahead of time. Please limit it to tickets where the order of lookups and refunds changes from ticket to ticket.

**Comment 2: a case that fits.** A customer reports that a parcel never arrived. Claude checks the order history and finds an old address, reads our policy articles on wrong addresses, then issues a refund or updates the ticket. A person should approve each refund.

**Comment 3: what the workflow gives us.** Each workflow step is its own Messages API request, which we log, grade and check before the next one runs. Our code confirms that the sorting request returned one of the expected ticket kinds and routes anything else to a person.

**Comment 4: risks to address.** An agent costs more, and its errors can compound. The freedom to choose that makes it useful also makes testing harder. It may run for many steps, so explain why we can trust its decisions.

**Comment 5: infrastructure.** The proposal includes building a place to run the agent. Managed agents supply a managed environment that runs an agent and its tools, so that part need not be built in-house.